**Transcript or hook log: two views into a Claude Code session**

Hooks in Claude Code are shell commands that fire on session events and can approve or block actions. Anthropic's December 11, 2025 article on configuring hooks describes two records for debugging them, and each answers a different question.

**The transcript.** Claude Code logs a session's tool calls and responses to a JSONL file with no setup, and every hook receives the file's location in a `transcript_path` field. To follow Claude's work live, tail that file and pass it through jq:

```bash
tail -f /path/to/transcript.jsonl | jq .
```

The transcript has a limit. It shows what Claude did, but it does not show why a hook approved or blocked something.

**The hook log.** For hook-specific debugging, the article recommends adding logging to the hook scripts themselves. Its example, a bash wrapper named log-wrapper.sh, writes to ~/.claude/hooks.log. After saving the hook's JSON input in a variable called `INPUT`, the wrapper pulls out two labels for each entry:

```bash
TOOL=$(echo "$INPUT" |
 jq -r '.tool_name // "n/a"')
EVENT=$(echo "$INPUT" | jq -r '.hook_event_name // "n/a"')
```

If either field is absent from the input, the log shows "n/a" in its place.

| | Transcript | Hook log |
|---|---|---|
| Setup | None | You add logging to your hook scripts |
| Example location | /path/to/transcript.jsonl | ~/.claude/hooks.log |
| Use | Watching what Claude did | Hook-specific debugging |